A hardware startup founder is setting up an AI tool for IP work and hopes it will also write the claims for his patent application, plus a formal legal opinion on his product.

The ip-legal plugin in Anthropic's claude-for-legal repository is intentionally out of both zones. Its cold-start-interview skill, the setup interview that writes a profile of the user's IP practice, tells Claude: "Don't draft patent claims or offer an opinion of counsel." If a user asks for either, Claude is to route them to a patent attorney or prosecutor.

The plugin does cover some patent-related work, including freedom-to-operate triage through `/ip-legal:fto-triage` and renewal status through `/ip-legal:portfolio`. Its README states that every output is a draft for attorney review and not a legal conclusion. For the claims and the opinion, the founder needs a patent attorney or prosecutor.